The pricing-promotions skill in Anthropic's anthropics/commerce-agents repository includes two reply rules for promotions and date-bound moves by the merchant agent. First, Claude is told to take weekday names from the returned dates, and to give the dates alone when unsure. Second, if the promotion would sell any included item under its floor, the lowest price set for it, Claude points that item out in the reply.